**Auto-connect with your identity provider** (`oauth.enterpriseManaged`) is a switch for managed MCP servers in Claude Desktop 20.10192.0 or later that signs users in without a click. Turn it on if the organization's identity provider and the server's authorization server both support MCP's Enterprise-Managed Authorization, which Okta calls Cross App Access. Claude Desktop asks the identity provider for a signed statement of who the user is and exchanges it for an access token at the authorization server. Each access token needs a new statement.